"Add an example to match" and "ask for options" are two practices for a better campaign-brief draft in Claude Cowork. The first means dropping an example you like into the working folder, the folder Claude reads from, so Claude matches its structure and voice. The second means adding "draft three versions with different angles" to the prompt, then picking the version that works best or mixing the best lines.